Kenji is a data analyst who has Claude rerun cleanup scripts over and over in a Claude Desktop Code session on macOS. He works in **Accept edits** mode and sits by the screen clicking approve, since many of the shell commands wait for him even though they run in the sandbox.

Claude Code's `sandbox.autoAllowBashIfSandboxed` setting fits his case. It starts off, and when it's `true`, most sandboxed shell commands run without asking the user for approval. That means most and not all, so Kenji should still expect an occasional prompt.

The setting concerns commands that are sandboxed. The sandbox applies on macOS, needs the `bubblewrap` and `socat` packages on Linux devices and Linux SSH hosts, and doesn't exist for shell commands on Windows devices. If Kenji's administrator sets the value through Claude Code managed settings, those settings can replace the sandbox that Claude Desktop supplies.